Priya runs a small translation service and wants a model that can hold a very long client glossary and several source documents in one conversation. She works in Claude Code against the Anthropic API and needs to know which Sonnet model she gets and what it costs.

Claude Code 2.1.284, released September 28, 2026, added Claude Sonnet 5.5 and made it the default Sonnet model on the Anthropic API. Its model ID is `claude-sonnet-5-5`. The release listed a 1M context window, which is the amount of material the model can consider at once, and pricing of $2/$10 per Mtok (million tokens), with cache reads at $0.20/Mtok. That cache read price belongs to Claude Sonnet 5.5, since it differs by model. Priya can confirm that her installed version is 2.1.284 or later:

```
claude --version
```